`mypy` and `pyright` output works as a safety net for an upgrade of the `anthropic` Python SDK from 0.x to 1.x. Once 1.x is installed, nearly every call site that was missed during the manual edits shows up as a type error. The coverage is close to complete without being total, so the checker runs alongside the other verification steps: repeating the searches for old patterns, `python -m compileall -q <scope>`, and any tests that work without credentials.